While reviewing a music-lesson app, a senior developer notices that the video join tokens stay valid for a whole day. He asks the author how brief they could reasonably be.

The Video SDK authorization reference in the partner-built Zoom plugin for Claude recommends short-lived tokens for security, with an expiry only 10 seconds away. In a Zoom Video SDK JWT (JSON Web Token), `iat` is the issued-at timestamp and `exp` is the expiration timestamp, and the reference sets them like this:

```javascript
const iat = Math.floor(Date.now() / 1000) - 7200; // 2 hours in the past
const exp = Math.floor(Date.now() / 1000) + 10;   // 10 seconds from now
```

Ten seconds is sufficient because the token is generated just before joining. The backdated `iat` satisfies Zoom's requirement that `exp - iat >= 2 hours`.